Code execution is a Claude API tool with two abilities: it runs Bash commands, and it creates, views and edits files, which includes writing code. Both happen in a secure, sandboxed container. Claude applies them to data analysis, visualizations, complex calculations, system commands and the processing of uploaded files, all directly within the API conversation. In the Python SDK, the tool is one entry in the `tools` list of `client.messages.create`:

```python
tools=[{"type": "code_execution_20250825", "name": "code_execution"}]
```